Your client doesn't have to send a `traceparent` header for an MCP server to get trace context from the Claude API. If an OpenTelemetry destination receives that request's spans, the API supplies a `traceparent` to the server. Sending the header yourself is the other trigger. In both cases the value arrives in `params._meta`, and two ways of connecting a server support it: the Managed Agents MCP connector and the Messages API's MCP connector.